Colleagues have suggested that Wei step up to run a Model Context Protocol (MCP) working group. Before saying yes, he wants to know whether he qualifies and how much of his week it will take.

The role is called Lead, or Facilitator in an interest group, and each MCP group has one or more of them. A Lead or Facilitator must hold at least Member status, the project-wide Member role, and show sustained engagement with the group's scope. They must be able to facilitate across organizations and represent several perspectives fairly. They also commit to running the group's operations, which for a working group Lead means 2 to 3 hours a week. Wei should confirm his Member status, consider whether he can chair fairly among other companies' engineers, and set aside those hours.